`claude agents` opens agent view, Claude Code's research-preview screen for dispatching and watching background sessions. On Windows, v2.1.248 made the command respond to the keyboard when launched in a terminal tab that an earlier program had left in win32-input-mode. Before that release, Claude Code didn't decode the key records that a tab in that mode sends.